**`claude update` and unrecognized models**

`claude update`, run in your shell, is the remedy when Claude Code warns that it doesn't recognize a model ID because the model is newer than your Claude Code version.

```bash
claude update
```

An unrecognized ID makes Claude Code assume a context window and auto-compact the conversation to fit that assumption. If the updated Claude Code recognizes the ID, the job is finished and no other configuration is required.